**Q: Network path reads in Claude Code: what happens under `dontAsk` vs `bypassPermissions`?**

They go in opposite directions. A network path is one that can reach another computer, such as `\\server\share\file` on Windows or `/net/fileserver/notes.txt` on macOS and Linux, and a read from one by tools like Read, Grep, or Glob gets its own permission check.

- **`dontAsk` mode**: Claude Code denies the read rather than showing the prompt.
- **`bypassPermissions` mode**: the read can run without this prompt.
- **Plan mode**: in an interactive terminal session with bypass permissions available, the read can also run without this prompt.

Looking up a network path can contact the host it names, and on Windows that contact can send the host your credentials.